# Diagnosing the MCP server lock in Claude Code managed settings

`allowManagedMcpServersOnly` is one of the five `allowManaged*Only` locks that administrators use to constrain parent settings, the settings a host application passes to Claude Code once `parentSettingsBehavior: "merge"` is deployed. These are the common surprises with it.

**The lock is on, but no server is blocked.** The lock needs a list to enforce. It blocks servers only if a managed source or the parent settings contain `allowedMcpServers`. The network lock behaves the opposite way: `allowManagedDomainsOnly` with an empty managed domain list cuts off all sandboxed outbound traffic.

**The lock is on, but the host's list decides.** When no admin list is in force, Claude Code accepts the parent's `allowedMcpServers`, because the lock enforces whichever list wins as the managed value. Put your own list beside the lock in the highest-priority admin source, where it blocks the parent's list:

```json
{
  "allowManagedMcpServersOnly": true,
  "allowedMcpServers": [{ "serverUrl": "https://mcp.internal.example.com/*" }]
}
```

Before Claude Code v2.1.223, a value for either key in any admin source blocked the parent's list.

**The lock sits in a lower-priority admin source.** From Claude Code v2.1.273 onward it applies from there too. While it is on, the managed list is taken from the highest-priority admin source that sets `allowedMcpServers`.

**Managed sources disagree about the lock.** With `managedSourcesBehavior` set to `"merge"`, the strictest value found in any of them applies, and that holds for every lock.

**The fleet uses `policyHelper`.** Claude Code then takes the locks only from the helper's output.